**Our company builds on Google Cloud, and a teammate says Managed Agents is a Claude API exclusive. True?**

Your teammate is mistaken. Claude Managed Agents, cloud sandboxes included, is offered on three platforms:

* Claude API
* Claude Platform on AWS
* Claude Models on Google Cloud (Anthropic managed)

The third entry is the one that matters for you, and note that it is specifically the Anthropic-managed offering on Google Cloud.

On all three platforms the feature has beta status, so none of them gives you a generally available version. The beta header that identifies it is `managed-agents-2026-04-01`. The same header and the same beta status cover cloud sandboxes, which are the isolated Linux containers on Anthropic-managed infrastructure where an agent in a `cloud` environment does its work.